Create Action URL is an endpoint in the user profiles part of the Claude API. It is called with the POST method on the following path, where `{user_profile_id}` identifies the user profile in question:

```
POST /v1/user_profiles/{user_profile_id}/action_urls
```

The call creates a link. That link sends the profile's end customer to the Verification Portal. In the Claude API reference, the endpoint appears under the heading Action URLs.